The Common Room Prospector usage guide, part of the partner-built Common Room plugin in anthropics/knowledge-work-plugins, covers requests that are ambiguous and could apply to both of its object types, `ProspectorCompany` (net-new companies) and `Organization` (accounts already in Common Room). In that case it tells Claude to ask the user: "Are you looking for net-new companies, or filtering accounts already in your workspace?"